Yuki is writing a helper for novelists that builds a profile card from a paragraph about a character. She is about to hard-code labels such as "hair" and "outfit" into the card layout. With Claude's tool use and an open-ended schema, `{"type": "object", "additionalProperties": True}`, the keys are not fixed in the tool definition. The model picks them.

In the Claude Cookbook's JSON extraction recipe (April 3, 2024), Python code gave `claude-haiku-5-5` a `print_all_characteristics` tool and this text: "The man is tall, with a beard and a scar on his left cheek. He has a deep voice and wears a black leather jacket." The model chose six keys:

```json
{
  "height": "tall",
  "gender": "man",
  "facial_hair": "beard",
  "distinguishing_marks": "scar on left cheek",
  "voice": "deep",
  "clothing": "black leather jacket"
}
```

Yuki's card should loop over whichever keys arrive in the `tool_use` block's `input`.